Secrets go into a Claude Managed Agents (beta) vault but never come back out through the API. Whatever is supplied as `secret_value`, `client_secret`, `refresh_token`, `access_token` or `token` is handled as sensitive and write-only, so responses omit it. These values are submitted in the `auth` object, whose `type` key chooses the credential type. In the Python SDK, the method that accepts them for an existing `vault` has this shape:

```python
client.beta.vaults.credentials.create(vault_id=vault.id, display_name=..., auth={...})
```